**Q: If I use the SDK middleware for Fable 5 fallback, do I still need to pull out credit tokens and add the beta header myself?**

No. A fallback credit token is the value a blocked Claude Fable 5 request returns so that the Claude Opus 4.8 retry bills the cached prompt prefix as a cache read instead of a cache write. The Anthropic SDK refusal-fallback middleware, available for Python, TypeScript, Go, Java and C#, sends the `fallback-credit-2026-06-01` beta header automatically on every request. Client-side fallback from Fable 5 to Opus 4.8 therefore gets cache-read billing without you managing tokens. Manual redemption is needed only when you write your own retry logic without the middleware or server-side fallback.